Adding one MCP server to an empty egress list can cut off the others on a Helm install of a Claude Enterprise MCP tunnel. Until the list has an entry, a default rule allows every pod in the release's namespace, and that rule ends with entry number one. So the remaining servers need entries as well. The list is the top-level chart value `networkPolicy.egress.mcpServers`, which needs the server whenever the chart's egress policy is on. It's worth checking when the proxy logs `DNS lookup failed` or `upstream connection failed`.